**An empty chart for hook activity**

Olu is a site reliability engineer who builds dashboards from his company's Claude Code telemetry. Teams there run two plugins with hooks: one from the official marketplace and one written in-house and published in the company's own marketplace. His panel for what hooks report has data for the first and nothing for the second, and he keeps rechecking the exporter.

The gap is expected. The OpenTelemetry event `claude_code.hook_plugin_metrics` shows what a plugin's hooks report, and Claude Code emits it only for hooks in official-marketplace plugins. The in-house plugin produces no such event.

Olu keeps the panel for the official-marketplace plugin. For the in-house one he can still count sessions with `claude_code.plugin_loaded`, emitted once per enabled plugin at session start, where its `plugin.name` reads `third-party` by default.